While wiring Claude into a multiplayer trivia game, a Go developer notices that his deploy script fills in a region name for every cloud setting. He wonders which region to put in the Claude one.

His backend uses the beta `googlecloud` client for Claude Models on Google Cloud (Anthropic managed), the Anthropic-operated Claude API reached through a Google Cloud project. Location is one of three values from which the client builds its endpoint, along with the project ID and the workspace ID. It is controlled by `ANTHROPIC_GOOGLE_CLOUD_LOCATION`, defaults to `global`, and should be left at `global`.

The simplest fix is to remove the variable from the script so that the default applies. If the script must state a value, it states the default:

```bash
export ANTHROPIC_GOOGLE_CLOUD_LOCATION=global
```